Tool search, prompt caching and context editing can run together in one long-running Claude agent, each handling a separate part of the problem. Tool search loads fewer tool definitions, the schemas describing the agent's tools, by letting Claude discover them on demand. Prompt caching amortizes the cost of the definitions that remain, without reducing their token count. Context editing trims stale tool results as the conversation grows. On Claude Platform the approaches can be combined because they target different sources of context pressure.